**Q: If I deploy a project with `managedProjects`, everyone works in one shared project, right?**

No. In Claude Desktop on third-party platforms (3P), `managedProjects` gives each user a separate copy of the project. The copy lives on that user's device and appears under **Projects**.

What the copies start with is the content that you wrote in the entry, including the instructions. Claude gets the project's instructions in every task in the project, so a user doesn't have to repeat them. For example, if the instructions say to write one short paragraph for each change, Claude receives that direction in each task in the project. The key requires Claude Desktop 20.10192.0 or later, and devices should be updated first because earlier versions don't recognize it.